# Review comments on a draft onboarding guide for Claude Code cloud sessions

A cloud session is a Claude Code session running on cloud infrastructure. The draft below contains four errors about the feature.

> "Open the Desktop app with **Local** selected and your session runs in the cloud."

**Incorrect.** With **Local** selected, the Desktop app runs the session on the developer's own machine, as do ordinary terminal and IDE sessions. A cloud session requires selecting an environment under **Cloud** in the environment selector. The other entry points are claude.ai/code, the **Code** tab in the Claude mobile app, and `claude --cloud` in the terminal.

> "To check a local session from your phone, make it a cloud session."

**Wrong feature.** Remote Control is what lets a developer reach a local session from a phone or browser.

> "`/web-setup` only reaches repositories that have the Claude GitHub App."

**Incorrect.** The command sends the local `gh` CLI token to the developer's Claude account, and sessions reach any repository that token can access, whether or not the app is installed. Please add that it best fits individual developers already using `gh`, that it is unavailable to organizations with Zero Data Retention enabled or the HIPAA configuration applied, and that Team and Enterprise plans hide it until an Owner turns on **Quick setup**.

> "After `/web-setup`, Auto-fix works on all your pull requests."

**Misleading.** Auto-fix for pull requests relies on the Claude GitHub App being installed on the repository. Installing the app there is what enables Auto-fix for that repository's pull requests, so the guide needs an installation step.